`prompts/05-survey-build.md` drives Step 4 (compile) in the `code-migration` skill of the Claude Code Migration Kit, and it runs once the translation queue is empty. Its sequence is survey build, then machine queue, then fixers without compiler access. Claude skips it entirely if Step 4 dissolved into Step 3, which happens when the target's typecheck is cheap. Step 5 (hello world, smoke) follows, then Step 6 (inherited suite burndown, or parity referee against the old code).